**I've pushed a dozen commits to my Claude Code plugin's GitHub repo and users still run the old code. How do I get them to follow my commits?**

Check whether your plugin's manifest pins a version:

```json
"version": "1.0.0"
```

Claude Code reads the manifest's `version` first when it computes a plugin's version, and it only replaces a user's cached copy when the computed version changes. With that line in place, everyone stays on the cached copy until you change the string, no matter how much you push. You have two options. Change the string whenever you want to release, or leave `version` out of both the manifest and the marketplace entry. With neither set, a `github` plugin is versioned by commit SHA, so users track your commits.